A mid-tier agent on Claude Managed Agents can consult a stronger model in the middle of a turn when `multiagent.agents` holds this roster entry:

```json
{"type": "advisor"}
```

The cost of each consultation comes from the `usage` of the advisor thread, and the lifecycle of that `anthropic.advisor` thread appears on the primary stream. The tutorial in anthropics/claude-cookbooks that teaches these points, along with the redacted delivery arm, is `CMA_consult_an_advisor.ipynb`.